**When a screen reader setting in Claude Code has no effect**

Since Claude Code 2.1.305, only three settings sources can supply the screen reader options: user settings, managed settings and `--settings`. A value kept in any other settings source does not apply. The change was listed in the notes for 2.1.307, dated October 21, 2026. It covers two names: the `axScreenReader` setting, and `CLAUDE_AX_SCREEN_READER` when that variable is written in a settings `env` block.